Anyone configuring a standards-based client for signing in with Claude (beta) should plan for two known deviations: the default ID token signature is ES256 instead of the RS256 default in OpenID Connect, and the app has no way to require a new sign-in. Using pushed authorization requests, defined in RFC 9126, is a choice and not a requirement. Apart from the deviations, the discovery document conforms to OpenID Connect Discovery 1.0, and the flow and ID token conform to OpenID Connect Core 1.0.